The product owner of a used tractor marketplace wants a promise: every time a background valuation returns, the buyer will see Claude's comment on it. The developer has added a tool that lets Claude message the user and answers wait calls with the recommended text, `A result arrived.`

The Claude API can't back that promise for async tool calls. The send-to-user tool and the recommended wait answer both make it more likely that the application gets Claude's reply or report, and no more than that. Claude can still write text and then call `wait`, and on some models text before a tool call can come back as a `thinking` block that is empty at the default `thinking.display`.

The model matters too. On Claude Fable 5, the recommended wait text helps less than it does on the other models.